First Impression is the opening check in the critique framework of the design-critique skill, from Anthropic's Design plugin in anthropics/knowledge-work-plugins. It covers the first 2 seconds of looking at a design. Its questions are what draws the eye first and whether that is correct, what the emotional reaction is, and whether the purpose of the design is immediately clear.